**What Claude's memory import flow shows**

Claude's memory import flow, the built-in tool for bringing memories from another AI provider into Claude, displays two things when it opens. It shows Anthropic's recommended export prompt, which the user sends to the previous provider to get its stored memories, and it shows a text box for pasting the results. The experimental feature is available on the web and Claude Desktop for Free, Pro, Max, Ultra, Team and Enterprise plans, except Enterprise organizations on the legacy memory experience.